The On-Call Kit sets a minimum list of connections for Claude Tag's access bundle, the service-account credentials that an Owner provisions for @Claude in Slack. The Owner must attach the metrics source, the log store and the code host, and the code host connection has to include the kit's repo so that Claude can read its playbooks. Connecting the pager is optional. All credentials should be read-only to start.